# Troubleshooting: the upgrade to Claude API version 2026-10-21 installed, but something is still old

Anthropic's SDKs and the `ant` command-line tool reach API version `2026-10-21` through new major versions. Four upgrade mistakes can get through installation and leave old code in place.

**The `ant` CLI is still v1 after `go install`.**
Cause: you used the old path, `github.com/anthropics/anthropic-cli/cmd/ant@latest`. It goes on installing the latest v1 release and prints no error or warning. Go requires a module at major version 2 or later to end its path in that version, so the CLI module is now `github.com/anthropics/anthropic-cli/v2`.
Fix:

```bash
go install 'github.com/anthropics/anthropic-cli/v2/cmd/ant@latest'
```

**The PHP package did not reach 1.0.0.**
Cause: `composer update` on its own never leaves your current version constraint. Version 1.0.0 of `anthropic-ai/sdk` is the first on `2026-10-21`.
Fix:

```bash
composer require "anthropic-ai/sdk"
```

**A TypeScript project contains two copies of `@anthropic-ai/sdk`.**
Cause: the core SDK moved to 1.0.0, but a platform package stayed behind. Pre-v1 releases of `@anthropic-ai/bedrock-sdk`, `@anthropic-ai/vertex-sdk`, `@anthropic-ai/foundry-sdk`, `@anthropic-ai/aws-sdk`, and `@anthropic-ai/google-cloud-sdk` need a core version below 1, so the package manager adds a second, older copy for them.
Fix: raise the platform package to v1, which needs v1 of the core SDK, in the same upgrade.

**A C# app installs cleanly but fails when it runs.**
Possible cause: `Anthropic` is at 13.0.0, the first version on `2026-10-21`, while a companion package is older than 1.0.0. The older package installs beside 13.0.0 but can break at run time.
Fix: move whichever of `Anthropic.Bedrock`, `Anthropic.Vertex`, `Anthropic.Foundry`, `Anthropic.Aws`, `Anthropic.GoogleCloud`, and `Anthropic.Mcp` you use to 1.0.0. That version needs `Anthropic` 13.0.0, so upgrade them together.